**`RAW_DATA_TYPE_SHARE` in the Zoom Windows Meeting SDK**

`RAW_DATA_TYPE_SHARE` is the data type that subscribes a Zoom Windows Meeting SDK app to a user's screen share, which is captured separately from camera video. It is passed with the user ID to the video helper's `subscribe` method. Frames still reach the app through `IZoomSDKRendererDelegate::onRawDataFrameReceived()`, the callback also used for video, but they hold share content rather than camera images. The Zoom plugin's raw capture guide shows the call:

```cpp
// Subscribe to share data instead of video
videoHelper->subscribe(userId, RAW_DATA_TYPE_SHARE);
```